**Failed hooks that block by default: Claude Code on Windows without Git Bash**

A failing hook usually lets the action proceed in Claude Code, but Windows machines lacking Git Bash are an exception. There, a command hook in shell form with no `onFailure` value can block the action when it fails or times out on `PreSkillShellCommand`, `PermissionRequest`, or `PreToolUse`. Printing non-denying JSON doesn't help if the exit code is anything besides 0 or 2. The case is recognizable by its error text: `blocking because Git Bash wasn't found, so only exit code 0 or 2 counts as this hook's verdict.`